An escape-room franchise generates hints with small programs in four languages, and Zanele wants them all to ask the same Claude model. She is unsure how each program should spell its name. The Claude API quickstart selects one model in two styles, depending on the Anthropic SDK.

Python and TypeScript pass the model ID as a string:

```python
model="claude-opus-5-6",
```

```typescript
model: "claude-opus-5-6",
```

C# and Go use a constant that the SDK defines:

```csharp
Model = Model.ClaudeOpus5_6,
```

```go
Model: anthropic.ModelClaudeOpus5_6,
```

The string separates the version digits with a hyphen, while the constants write them as `5_6` with an underscore. In C# the constant is a member of `Model`, and in Go it sits on the `anthropic` package as the single name `ModelClaudeOpus5_6`. Zanele puts the matching line in each program's Messages API request parameters.